Custom UI extensions are usually the most drift-prone part of an iOS app after a Zoom Meeting SDK upgrade, which is why they should be re-tested first when regressions appear. A developer should also check protocol and category signatures against those of the previous version. Both the claim about drift and the two steps come from the Zoom plugin's "iOS Common Issues" guide, kept under partner-built in Anthropic's knowledge-work-plugins GitHub repository.